**Q: A break in anthropics/terraform-provider-anthropic only shows up during an API call, so CI's compatibility job can't see it. I assume I ask for a provider test rather than a tfcompat check?**

That assumption matches REVIEW.md. Where the `breaking-changes` job cannot see a class of break at all, because it happens while talking to the API, the reviewer asks for a provider test instead of a `tools/tfcompat` check. The job has Terraform validate, plan and plan to destroy under the base and the head, and it never applies. REVIEW.md lists what happens while talking to the API among the places where the job is blind: `Configure`, `Create`, `Read`, `Update`, `Delete` and `ImportState`. For a missed break that the job is able to see, the request is a new `tools/tfcompat` check.